**The key is enabled, yet the error says disabled**

An enabled customer-managed encryption key (CMEK) rules out only the first of four causes. Next, see whether someone removed Anthropic's access, using your provider's setup page as the reference. On AWS KMS, two checks follow: a key policy that names workspaces while omitting yours, and after that an IP condition that shuts out Anthropic's outbound IP addresses. Once the cause is fixed and access comes back, two limits apply. All four situations surface on Claude Platform as the same 400 error, `cmek_key_disabled`.